Prompt caching, in Anthropic's measurements for the Claude API, was the largest single cost lever on every model and every benchmark tested, and it cut agent-loop cost several-fold at high hit rates. Those results are directional, not guarantees for a given project. The robust configuration for an agent loop has two parts: one explicit breakpoint on the static prefix (the content that stays the same across requests) and top-level automatic caching for the tail of the conversation.